`max_tokens` tops out at 128,000 on Claude Opus 5.6, and that maximum is the value recommended for agentic coding. Other work at `xhigh` or `max` effort, the two highest token-spending levels, should start at 64,000. Stream the response when using limits this large. Thinking counts toward the limit even if its content isn't returned, so leave room for it. The parameter is spelled `maxTokens` in the Java and PHP SDKs and `MaxTokens` in the C# and Go SDKs.